A cluster operator hardens a new SandboxTemplate, then realises that the pool of pre-created sandboxes may still point at last quarter's template. He has been comparing the names by eye before each rollout.

The preflight checks of `cma-dispatcher`, which gives each CMA session a sandbox pod, make this comparison on the claim path (`-claim-mode sandbox_claim`). They confirm that the SandboxWarmPool's `sandboxTemplateRef` names the same SandboxTemplate that the later checks inspect, because session pods come from the pool's template. They also confirm that `agents.x-k8s.io/<version>` serves `sandboxes`, and that `extensions.agents.x-k8s.io/<version>` serves `sandboxclaims`, `sandboxtemplates` and `sandboxwarmpools`.

The direct path (`-claim-mode direct`) creates Sandboxes without claims or a pool. There the API check asks only for `sandboxes` and `sandboxtemplates`, and the warm-pool check is dropped.